Consider an internal help tool built on Claude that answers questions from a company handbook. When an employee submits a question, the handbook passages relevant to that prompt have to be found before any text is generated. Those passages and the employee's original question then go to the model, which lets them shape its reply. The lookup happens at runtime, triggered by the query. This pattern is retrieval augmented generation, abbreviated RAG.